Spotting a market trend means watching several kinds of evidence: where top talent is moving, how customer expectations are evolving (mobile-first, AI-assisted, privacy-conscious), which new regulations are arriving, what new platforms, APIs or capabilities have appeared, which topics conferences focus on, what venture capitalists are funding, and what analysts such as Gartner, Forrester and IDC report on market size and trends. These seven inputs make up the trend-identification list in competitive-brief, a skill within Anthropic's product-management plugin.